**Comparison: the connector and two interface references in ThoughtSpot Spottercode**

ThoughtSpot Spottercode, a plugin in the Claude marketplace, includes two kinds of component, and its listing describes them in different ways. One component is defined by where it connects. The others are defined by the guidance they give.

The connector is called Spottercode. Its entry in the listing consists of the name and a destination: "Connects to spottercode.thoughtspot.app". Alongside it, the plugin includes three items named get-developer-docs-reference, get-rest-api-reference and get-visual-embed-sdk-reference, each with a description that begins with the words "Guidance for".

Two of those three are tied to a named ThoughtSpot interface. The table sets them beside the connector.

| Component | What the listing says | Address or interface named |
|---|---|---|
| Spottercode | Connects to spottercode.thoughtspot.app | spottercode.thoughtspot.app |
| get-rest-api-reference | Guidance for working with the ThoughtSpot REST API v2 | REST API v2 |
| get-visual-embed-sdk-reference | Guidance for embedding ThoughtSpot content in web applications using the Visual Embed SDK | Visual Embed SDK |

The two guidance items in the table differ in how narrowly they state their purpose. For get-rest-api-reference, the activity is given broadly as working with the API, and the version is fixed at v2. The description of get-visual-embed-sdk-reference gives no version number, but it is more specific about the job: the content being embedded is ThoughtSpot content, the place it goes is a web application, and the means is the Visual Embed SDK.